**Failed searches: free retries, or counted toward `max_uses`?**

*Messages API, web search tool, cap set to 3. One search failed. Do I have 3 left or 2?*

Two. The `max_uses` parameter on Claude's web search tool limits the number of searches in a single turn, and a failed search uses up one of them just as a successful search does.

Keep that in mind when you pick the number. A single-fact query typically takes 1–3 searches, so a cap of 3 covers the usual range but leaves little room for a failure. Comparative research, or research that covers several entities, can use 10 or more searches, and a cap of 3 would likely be too low for that work. The setting belongs on the tool entry:

```json
{"type": "web_search_20250305", "name": "web_search", "max_uses": 3}
```